Jin asked for a full-screen security scan and got scrolling text. The cause depends on whether a message came first.

With `claude-security --tui` from the Claude Security plugin for Claude Code, the message "The full-screen view is off" means that Node.js is missing or too old, the plugin's path has a `*`, or the view stopped on an error. The scan continues, but one `Ctrl+C` now stops it. Before the next scan, Jin should check `node --version` and the plugin's path.

Lines of text with no message have other causes: output is a pipe or a file, input is one (with `--yes`), or `TERM` is `dumb` or, on Linux, not set. The fix is to use no pipe and no redirect and, on Linux, to run:

```
export TERM=xterm-256color
```